**I'd assume an agent like Claude Tag sticks with its first diagnosis and always pushes a fix. Is that what Carvana saw?**

Carvana's wholesale platform team saw otherwise during its two-week test, as reported in Anthropic's case study. While triaging a build failure, Claude Tag walked back its own first conclusion when a retry proved it wrong. When told that an infrastructure outage was the likely cause of one alert, it stood down, checked that nothing bad had slipped through, and flagged the follow-up for once the outage cleared. It also traced an intermittent reporting gap to a downstream service instead of the system initially suspected, scoped a feature request down to a precise set of changes, and caught a design trap the requester had missed.